**Keeping a proxy from handing one user's credentials to another**

A CDN or reverse proxy in front of a configuration endpoint may store a response and replay it for the next caller. For Claude Desktop this matters because the bootstrap server, an organization-hosted HTTPS endpoint that answers with per-user JSON configuration, can put inference credentials in that response. A second user could then receive the first user's credentials. The required protection is the `Cache-Control: no-store` header on the response, written in Node.js as:

```js
res.set("Cache-Control", "no-store");
```